The three-arm protocol is the method for validating a preserved-thinking migration on the Claude API when the project has an eval. Preserved thinking, on models such as Claude Fable 5.2, ties each `thinking` block to the conversation that produced it, so editing earlier turns invalidates later reasoning. The protocol is an A/B/C experiment on one frozen set of inputs. Its arms are the current harness (the code that builds requests), the current harness with `drop_block`, and the fixed harness with `drop_block`. That setting makes the API discard invalidated reasoning instead of failing the request.